# Design note: handling unsupported tool types on the Claude API

## Context

An application that sends Anthropic-defined tools, such as computer use, identifies each one by a tool type. Computer use types are versioned, for example `computer_20251124`, and a model may not accept a given version.

## Failure mode

A computer use version that the model doesn't accept yields a 400 `invalid_request_error`. For Claude Opus 5.5 on the Claude API, the message opens as follows:

```text
'claude-opus-5-5' does not support tool types: computer_20251124.
```

Including the beta header for that tool version leaves the outcome unchanged.

## Decision 1: one handler for all Anthropic-defined tools

The phrase `does not support tool types` isn't specific to computer use. The Claude API uses the same message whenever a model lacks support for an Anthropic-defined tool type. The handler therefore matches on that phrase instead of on a computer use name.

## Decision 2: log the whole message

After the words `Did you mean one of`, the error lists the tool types that the model accepts. Truncating the message would discard that list, so logs keep the full text.

## Decision 3: resolve computer use mismatches in one of two ways

1. **Move to the computer use toolset.** Where the model supports it, `computer_toolset_20260801` takes the place of `computer_20251124` or `computer_20250124`. Changing the type is the first step, and the migration includes further changes. For that reason the handler reports the error and does not swap the string automatically.
2. **Use an earlier version.** This works only when an earlier tool version is listed for the particular model and platform, and some combinations may have none.